The standalone Claude Science desktop app has closed, and Claude Science now lives in Claude. Access to the old app ended on December 16, 2026, with Enterprise access running until January 8, 2027. The end of access does not delete a member's saved work. To keep using that work, a member adds it to Claude at claude.ai/move-claude-science.